A developer at an investment firm supports analysts who ask repeated questions about the same pile of deal documents. She wants a worked example of an agent that reads the pile once and answers from what it wrote down.

The knowledge-wiki quickstart does this. It lives in the `managed-agents/knowledge-wiki` directory of Anthropic's `claude-quickstarts` GitHub repository and is built on Claude Managed Agents. It takes a real M&A data room, the set of documents reviewed in due diligence on a deal, and builds it into a knowledge wiki. The wiki is plain markdown held in a versioned memory store. The whole build is one dynamic workflow run inside one Managed Agents session, and the quickstart then queries the finished wiki.

She can run the tutorial top to bottom once on the M&A example and then point it at her firm's own documents.